Kowalah is a plugin listed in the Claude marketplace on claude.com. The listing names its intended users as marketing team leaders who are rebuilding how their team works. The page for the plugin carries an "Add to Claude" button and a "What's included" list, which shows a Kowalah connector and a set of marketing skills.